The clinical-trial-protocol skill in anthropics/healthcare gives directions for hypotheses beyond a single primary endpoint. If a protocol has multiple primary endpoints, it states hypotheses for each one and specifies a multiplicity adjustment, meaning the adjustment made for testing several hypotheses. If formal testing is planned for key secondary endpoints, the protocol states their hypotheses too and specifies whether that testing is conditional on the primary endpoint reaching significance.